**Q: I'd like to see what Claude intends to do before it starts on a task. Do chats and tasks in Claude Desktop have anything like that? We're a 3P organization.**

They have plan mode. Claude Desktop v20.24353.0 (2027-01-05) added it to both chats and tasks for third-party (3P) deployments. You ask Claude to plan first, Claude presents its plan, and it starts the work once you approve that plan.

For example, before a task that reorganizes a folder of files, you can ask for a plan and read it, and Claude begins after your approval.